**Can I reuse the same five-level effort loop for every Claude model we run?**

Only after checking each model. Effort controls the tokens Claude spends on a response in the Claude API, and the levels on offer differ by model. In particular, `max` and `xhigh` are not available on all of them. Anthropic's Effort documentation lists which models support those two levels.

For an effort sweep, meaning one prompt sent at each level for comparison, trim the list to what the model has. A Python sweep for a model that has neither top level would iterate over this tuple:

```python
levels = ("low", "medium", "high")
```

A model that supports all five keeps `"xhigh"` and `"max"` as well.